**`--stats` mode of `/law-student:flashcards`**

The `--stats` mode of the flashcards skill, in the law-student plugin of Anthropic's claude-for-legal repository, gives a progress snapshot for each subject. It reports total cards, the distribution across buckets (the levels new, learning, review and mastered), cards due today and cards reviewed this week. It also highlights any card that has bounced down to `new` more than twice. The skill treats those as stuck concepts worth drilling verbally with `/law-student:socratic-drill`.